**Structuring a Claude Code plugin with 100+ files**

For a large Claude Code plugin of 100+ files, one with multiple developers, or one that needs clearly separated concerns, the plugin-structure skill (plugin-dev plugin, anthropics/claude-plugins-official) advises dividing the work into layers. The user interface lives in `commands/`, orchestration in `agents/` and knowledge in `skills/`. Core business logic goes in `lib/core/`, external services in `lib/integrations/` and helper functions in `lib/utils/`. This design is named layered architecture.